**Naming a remote machine with `OTEL_RESOURCE_ATTRIBUTES`**

`OTEL_RESOURCE_ATTRIBUTES` can carry a machine name so that Claude Code telemetry shows where a Claude Desktop SSH session ran. Add it on each remote machine, in the managed settings file the session reads, inside the `env` block that turns telemetry on:

```json
{
  "env": {
    "CLAUDE_CODE_ENABLE_TELEMETRY": "1",
    "OTEL_METRICS_EXPORTER": "otlp",
    "OTEL_LOGS_EXPORTER": "otlp",
    "OTEL_EXPORTER_OTLP_PROTOCOL": "grpc",
    "OTEL_EXPORTER_OTLP_ENDPOINT": "http://collector.example.com:4317",
    "OTEL_RESOURCE_ATTRIBUTES": "host.name=build-7"
  }
}
```

Type the actual name into every machine's file. Claude Code performs no expansion on the value, so `host.name=$(hostname)` reaches the backend as exactly those characters.